**Saying no once without closing the door**

If you would rather keep your calendar, email or other claude.ai tools out of one particular Slack task, you can refuse for that task alone. Claude leaves your personal connectors untouched, and it may ask again on a future request. In Claude Tag, the option that does this is **Don't allow** on the private prompt in the thread.